Evidence of how a competitor positions itself can be found in its own words. For a public company, earnings call language is one such place; analyst briefing materials are another. Sales pitch decks help when they have been leaked or shared by prospects, which sometimes happens, and the headline and subheadline of the homepage and product descriptions on app stores or review sites round out the list. The competitive-brief skill in Anthropic's product-management plugin gives these five as its inputs for positioning analysis.